**Estimating summarization spend for a long chat**

To forecast what summarizing costs in a long Claude conversation, count the times the application asks for a summary, not the turns that come after. With on-demand compaction (in beta on select models under `compact-2026-09-04`), the summarization call is what gets billed as compaction. A chat that is summarized twice and then continues for many turns has two such calls to account for. The turns in between carry the summary in `messages` with no added compaction cost, in the form of the signed `compaction` block.